`CLAUDE.md`, the project instruction file in Claude Code, is covered by Anthropic's prompt caching. For Claude for Enterprise customers, the first request in a session pays the full input-token price for the file. Subsequent requests made within roughly five minutes of each other hit the cache and are billed at the much lower cache-read rate. Because the cache is content-addressed, any change to `CLAUDE.md` invalidates it, and the following request pays full price again.